**Someone told me that if you get kicked out of Code with Claude you at least get your money back. True?**

No. Anthropic reserves the right to remove any attendee without refund for violating the Code with Claude Code of Conduct or the Conference Terms & Conditions. Under the Code of Conduct, anyone asked to stop harassing behavior or another violation must do so immediately. When a participant engages in unacceptable behavior, organizers may take any action they deem appropriate, up to and including a formal warning, removal from the conference without refund, or notification of and engagement with local law enforcement.